**The row says `scope.type` is "user". That means someone set a personal override, right?**

*This is from `GET /v1/organizations/spend_limits/effective` on Claude Enterprise:*

```json
{
  "scope": { "type": "user", "user_id": "user_01AbCdEfGh" },
  "source": { "type": "seat_tier", "seat_tier": "enterprise_standard" },
  "spend_limit_id": "spl_01XyZaBcDeFgHiJkLmNoPq"
}
```

No. In the Spend Limits API the two fields can differ, and `source` is the one that tells you where the limit came from. This member's limit comes from the `enterprise_standard` seat tier. A per-user override would show a `source` type of `user`.

The complete row has more fields than your excerpt. It includes `currency`, `period`, and an `actor` object of type `user_actor`, which carries `user_id`, `name`, `email_address` and a `deleted` flag.